**Building a small client factory for Claude on Agent Platform (Python)**

A company sells one product in two plans and wants each plan's routing defined in one place. It uses Claude Models on Google Cloud (Google managed), where an SDK client's endpoint type comes from the region value supplied when the client is created.

```python
from anthropic import AnthropicVertex

REGIONS = {
    "standard": "global",
    "us-routed": "us",
}

def make_client(project_id, plan):
    return AnthropicVertex(project_id=project_id, region=REGIONS[plan])
```

The `standard` plan maps to `"global"`, the recommended endpoint, on host `aiplatform.googleapis.com`. Requests may land in any region that has capacity available, which suits callers who want the highest availability and have flexible data residency (where requests are sent).

The `us-routed` plan maps to `"us"`, a multi-region endpoint on `aiplatform.us.rep.googleapis.com`. Requests stay among United States regions, with better availability than one region provides. A European plan would add `"eu"`, served from `aiplatform.eu.rep.googleapis.com`, which confines requests to European Union regions. For Claude 4.5 and later models, either multi-region choice is priced 10 percent above global, so only the `standard` plan escapes that premium.

A cURL health check can't reuse this factory. Without an SDK client there is no `region` argument, so the script expresses the endpoint type in the URL, through the host and the `locations` segment.

Both plans can start on pay-as-you-go, which global, multi-region and regional endpoints all accept. If the company later wants provisioned throughput, it must look up each model separately: the model's page, opened from Google Cloud's "Anthropic's Claude on Google Cloud models" documentation, shows which endpoint types offer it.